**`cleanupPeriodDays`**

`cleanupPeriodDays` is a Claude Code setting, placed in `settings.json`, that changes how long session transcripts are retained. A transcript is the local JSONL file holding a saved conversation. The default retention is 30 days, and transcripts age out under Claude Code's retention sweep rules. Archiving a session in the session picker doesn't exempt it: its transcript is still deleted under those same rules.